`/corporate-legal:customize`, the profile-editing skill of the corporate-legal plugin in Anthropic's claude-for-legal repository, offers an example about the AI bulk-review trust level, a setting in the M&A module. When the user moves it from "check every row" to "spot-check 10%", the example has Claude explain that `/ai-tool-handoff` "will QA a 10% sample rather than every extraction." QA here means quality-checking the extractions.